**`automatic3pImport` and Cowork folders**

`claudeAiImport` with `automatic3pImport` is the Claude Desktop managed setting under which content is copied over in a move. Version 5.1231.0 (2026-11-10) changed what that copy preserved: it kept the descriptions and folders of Cowork projects, and the folders of Cowork sessions. The person is not asked before those folders are connected again. As a result, Cowork can read and change the files in them just as it could before the move.